Michael Carpenter is Director of Product on Twilio's Programmable Voice team and, at the time of Anthropic's customer Q&A with him, had spent 11 years at the company helping developers build on its communications APIs. According to that Q&A, he built a development system called the Feature Factory over 51 days, working solo with Claude Code. Twilio, his employer, provides programmable tools and APIs that let developers and businesses integrate voice, video, text messaging, email and authentication directly into their own applications.